A parent-organization key lets you run `axt-verify` for child organizations, but not through a single shared job. Anthropic keeps one Access Transparency transparency log (beta) per organization, so the verifier is run as a separate copy for each child. Every copy gets its own `--org` value, the child's organization UUID, and its own `--state` file, where that child's last verified checkpoint and progress are stored between runs. Take each child's UUID from the Claude Console.